# Choosing a Spend Analytics Surface in Claude Enterprise

Claude Enterprise offers three ways to read spend, and each suits a different kind of question.

| The need | Surface to use | What it provides |
|---|---|---|
| The regular spend review | Analytics dashboard | Adoption and spend trends, including spend by model, top consumers and where usage is climbing |
| A one-off question that needs no report | Analytics chat | Answers to ad-hoc questions asked in plain language |
| Reconciliation and chargeback | Analytics API | The same usage and cost data, pulled programmatically into the organization's finance tooling |

**When the task recurs and is about trends,** choose the dashboard. Spend caps, the ceilings set on spend, deserve a review on a regular cadence, and that review should run in both directions. It asks which members and groups are reaching their caps and which are using much less than theirs. Knowing both lets an admin get ahead of increase requests and balance spend better across the organization.

**When someone needs a single answer,** choose Analytics chat. A question like "who spent the most this month, and on which model?" can be typed as written.

**When the numbers must end up in a finance system,** choose the Analytics API. A Primary Owner generates its key, so a team planning the integration needs to involve that person.